Dana runs an order-status bot on the Claude API and plans to make it quicker by telling it to talk less and reason less. The Claude Cookbook's latency optimization guide (November 2, 2026) weighed four such levers for its example agent and ruled out each one:

- A no-commentary prompt had little to remove, because the agent wrote almost nothing between tool calls.
- Per-turn effort, which tunes effort from one turn to the next, didn't apply, because each task was one job at one difficulty.
- Sonnet 5.5's `between_tools`, which skips the think instead of showing it, found no up-front think to skip, because replies opened with a lookup.
- Thinking off failed the accuracy bar at every effort level.

Dana can read her transcripts for commentary between tool calls, mixed difficulty and up-front thinking, and should measure accuracy on her own eval before turning thinking off.